**Decision guide: what enters Claude's context, and what leaves it**

Each need below maps to one Claude Platform feature.

| Need | Feature |
| :-- | :-- |
| Current information from the web | Web search tool |
| Full content of a page or PDF at a known URL | Web fetch tool |
| Control over reachable sites | Web domain restrictions |
| Citable results from your own search system | Search results |
| Fewer tool definitions loaded | Tool search tool |

Web search and web fetch are both server tools, and allowed or blocked domain lists apply to each. Their dynamic filtering has Claude write and run code that reduces the material before it lands in the context window. Search results are content blocks with a source and title, and Claude cites them just as it would web search results. The tool search tool lets Claude look through your tool catalog and load only the definitions that it needs.

When history has already grown, ask who should start the summary. For an automatic approach, choose threshold compaction, where the API summarizes older context inside the request after a token threshold is reached. To control the timing, choose on-demand compaction in the Messages API, where Claude writes the replacement summary at your application's request.

On-demand compaction then offers further choices. Keep-tail compaction suits cases where the last few turns must survive verbatim after the summary. Background compaction lets the conversation proceed on its full history until the summary arrives and is swapped in. Applications on the SDK tool runner can call its compaction helper method, which sends the request once the current turn and its tool calls are done.